For interacting with the NotePlan app on macOS from Claude, the Claude marketplace carries a plugin in the form of an MCP server. That plugin is called Noteplan, and its page is found at claude.com/marketplace/plugins/noteplan. A person who keeps notes and tasks in NotePlan on a Mac would look for this entry among the marketplace's plugins.